The `k12-lesson-plan-creation` skill in anthropics/k12-teacher-skills grounds a math lesson in standards in one of two ways, following "Step 2 — Ground in standards" in its SKILL.md. If the Learning Commons Knowledge Graph is connected, Claude is told to use the Mathematics section of `references/learning-commons-kg.md`. If it is not connected, Claude proceeds from best knowledge and adds the disclaimer footer. The Knowledge Graph is a Claude connector that gives access to academic standards across all 50 states and the progressions beneath them.